# From First Episode to Advanced Samples: A Zoom Team Chat Sequence

Ten official Zoom Team Chat sample applications, all in Node.js, are reviewed in `samples.md`, a reference file in the team-chat skill of the Zoom plugin. The plugin sits in the `partner-built` folder of Anthropic's knowledge-work-plugins repository on GitHub, and the file extracts patterns and best practices from the samples. Its complexity ratings give an order in which they can be read.

**Starting point.** The single Beginner-rated sample is chatbot-nodejs-quickstart, found at github.com/zoom/chatbot-nodejs-quickstart. The reference labels it the place to start and recommends it to people building a chatbot for the first time. It is an official tutorial series of 9 episodes that runs from setup to advanced features:

1. Setup and sending messages
2. Handling events
3. Slash commands
4. Markdown and emojis
5. Reactions and interactive messages
6. Threaded replies
7. Searching messages via API
8. Scheduling messages
9. Zoom Workplace App integration

**Middle stage.** Six samples carry the Intermediate rating, one step above the quickstart.

**Final stage.** The Advanced rating, the highest of the three levels, belongs to three samples. The reference lists zoom-erp-chatbot-sample as best for enterprise integration. It lists task-manager-sample as a full CRUD application, meaning one that creates, reads, updates and deletes records. For Snowflake data integration it points to zoom-teams-chat-snowflake-sample.